**Decision guide: a deploy or rollout is not moving**

This guide draws on the deploy-rollout triage reference in Anthropic's On-Call Kit, a worked example built on fictional incidents.

**Is the change bad, or the machinery?** Look at the deploy system's own error rate and queue, not only the service's. The reference's example query, where `{{metrics}}` is a placeholder for the team's metrics capability, is:

```
{{metrics}} → deploy.pipeline.state, deploy.queue.age
```

**Did a deploy report failure?** Fetch the complete log of one representative failed deploy from the log store. The summary line is not enough, because many such "failures" are admission or policy rejections, or quota errors, that look like code problems.

**Have deploys stopped across the whole fleet while the deploy system is healthy?** Check for an org-wide policy or admission change in the same window. If there was one, an enforcement layer is usually rejecting what it used to accept, since enforcement fails closed. Read the admission log for the named policy, then route the incident to the policy owner with the exact rejection line.

**Is the rollout stalled between canary and full?** Check whether the metric read by the ramp gate stopped emitting, as opposed to turning red. In that case the gate usually fails closed on missing data and is waiting for a signal that will never come. Either repair the signal or have a human explicitly decide the step; "no data" must never be read as "healthy". The reference marks this pattern as unverified, seen once.

**Did a retry get things moving, with nothing else changed?** Expect the problem to return, because this usually indicates a race or a dependency blip. Record it in `lessons.md` as unresolved and note the retry.